**Why a Zoom Video SDK delegate has so many empty methods**

More than 80 callbacks have to be defined in a Windows Zoom Video SDK delegate class, and a method the app does not use still gets an empty body. Part of that total comes from SDK v2.4.x, when the count rose significantly as breakout rooms (called subsessions), broadcast streaming, whiteboard, RTMS and enhanced annotation support brought new callbacks. Both points come from the Windows Video SDK delegate reference in the Zoom plugin for Claude, and the interface they describe is `IZoomVideoSDKDelegate`.

```cpp
void onProxyDetectComplete() override {
}
```